**`@` in the Claude Code prompt**

`@` triggers file path autocomplete in Claude Code, which is how a file path is mentioned in a prompt. It has a second use in sessions with cross-session messaging, the feature for passing messages between your sessions. There, typing at least one letter after the `@` makes Claude Code also suggest your other live sessions on this machine, so you can tell Claude to message the one you pick. The session suggestions require Claude Code v2.1.232 or later.